On Monday a graduate student reads papers. By Wednesday he is converting files from one format to another so that two analysis packages will cooperate, and on Friday he is redrawing plots for a draft. He wonders whether any tool spans the whole week, including the tedious gaps.

Anthropic's research app Claude Science covers six workflow archetypes that fill a biologist's day: literature review, experiment planning, data management, data analysis, figure generation, and scientific writing. Its starting thesis targets the toil between those six: database schemas, format conversions, and package interop, which sit between a question and its answer. The aim is that the scientist keeps the design decisions and the interpretation. For this student, the Wednesday conversions are the part the app means to remove, while choosing the experiment and reading the result remain his.